**Q: Why does the Brand Voice plugin trust templates, transcripts and even outdated documents more when a company has no official brand guide?**

The source-ranking reference for the discover-brand skill, part of Tribe AI's Brand Voice plugin for Claude Cowork, gives one reason per category for raising trust weights when no AUTHORITATIVE sources (official, approved brand documentation) exist:

- OPERATIONAL: templates become the primary explicit evidence.
- CONVERSATIONAL: transcripts are the best signal for how the brand actually communicates.
- CONTEXTUAL: design and competitive context is more valuable without formal docs.
- STALE: even old docs matter more when nothing current exists.

These reasons apply only to the case where discovery turns up zero AUTHORITATIVE sources. Otherwise the default weights stay in place.